The `inference_geo` request field, given the value `"us"`, limits inference to the US on Claude Models on Google Cloud (Anthropic managed) and brings a 1.1x price multiplier with it. That figure equals the multiplier the Claude API applies for US-only inference. The match covers the multiplier alone and does not establish that per-token prices are the same on the two platforms. The field goes in the body of each request that needs US-only inference:

```json
{ "inference_geo": "us" }
```